**Q: I want to try the TRES Finance plugin, and later tinker with a local copy. It's MIT-licensed and I can load it from a folder, right?**

Right on both counts. The TRES Finance plugin, which brings blockchain accounting workflows, ledger management and transaction analysis to Claude Code, is released under the MIT license. The regular installation goes through the Claude Code plugin system:

```bash
/plugin marketplace add tres-finance/tres-finance-plugin
```

For local development, start Claude Code with the `--plugin-dir` flag pointing at the plugin's directory:

```bash
claude --plugin-dir ./tres-finance-plugin
```